Olivia operates an aggregator, a service that builds its own index of Model Context Protocol (MCP) servers from registry data. Her cleanup job drops an entry only when it vanishes from the upstream API, yet a server she heard was taken down keeps showing up in her results.

The official MCP Registry, which is in preview, normally does not make removed entries disappear. Removal sets the server's `status` to `"deleted"`, while its metadata stays accessible through the MCP Registry API. Aggregators may then drop the server from their indexes, so Olivia's job should check the `status` value for `"deleted"` instead of waiting for the record to go missing. In extreme cases, for example when the metadata itself is unlawful, the registry may overwrite or erase the metadata.